**Our app writes the first few words of Claude's reply itself and lets the model finish. Can we keep that trick on Claude Haiku 5.5?**

No, it has to be replaced. The technique is called assistant prefill: the `messages` array of a Messages API request ends with an assistant turn, and the model continues it. When you migrate to Claude Haiku 5.5, those requests should finish with a user turn instead.

Before, ending on a prefill:

```json
"messages": [
  { "role": "user", "content": "..." },
  { "role": "assistant", "content": "..." }
]
```

After, for `claude-haiku-5-5`:

```json
"messages": [{ "role": "user", "content": "..." }]
```

This holds for code coming from Claude Haiku 4.5 and from older Haiku models.